Whether every account can see an Anthropic environment, or only its owning account can, is something a Terraform configuration can check. An environment open to all accounts reports "organization", while one restricted to its owner reports "account", and no other values are available. The attribute carrying this visibility setting is `scope`, read through the `anthropic_beta_environment` data source of the public beta provider `anthropics/anthropic`.